**Q: Link the staff org now, sort out Cyber Verification Program access next quarter. Any problem with that order?**

**A:** There may be. Linking an internal organization (the separate organization for your staff's use of Claude) for Enterprise Frontier Safeguards (EFS, in beta) can rule out some Cyber Verification Program access levels. If applying for one of those levels is in your plans, even a quarter away, ask your Anthropic account team first, before the link is made.

Order matters because the link to the organization that carries your customers' traffic can't be undone afterward. The program is described at https://support.claude.com/en/articles/14604842.